Freelance camera operators send a film production company their bills as text pasted into an email, each laid out differently. The developer of the production's budgeting tool wants the bill number, date, name and total in separate columns, and has been splitting strings on colons to get them.

Claude Platform's structured outputs suit this task. The request carries a JSON schema naming the wanted fields, and Claude's response follows that schema, so the program reads fields instead of searching prose. In the Anthropic Python SDK, a Pydantic class supplies the schema:

```python
import anthropic
from pydantic import BaseModel

class CrewBill(BaseModel):
    invoice_number: str
    date: str
    customer_name: str
    total_amount: float

client = anthropic.Anthropic()
bill_text = "Invoice #88, 2024-03-02, for Northlight Films. Total: $900.00"

response = client.messages.parse(
    model="claude-opus-5-6",
    max_tokens=4096,
    output_format=CrewBill,
    messages=[{"role": "user", "content": f"Extract invoice data from: {bill_text}"}],
)
print(response.parsed_output)
```